**I scripted three KMS keys for our three EFS regions. Overkill?**

*We'll use `us`, `eu` and `global` for Claude on Google Cloud, and I'd also like my create flags checked.*

Three aren't required, since one key can serve several Enterprise Frontier Safeguards (EFS, beta) regions. Pick a `LOCATION` that fits your data residency rules, then create the ring and an HSM-protected encryption key:

```bash
gcloud kms keyrings create KEY_RING \
  --project=KEY_PROJECT_ID --location=LOCATION

gcloud kms keys create KEY \
  --project=KEY_PROJECT_ID --keyring=KEY_RING --location=LOCATION \
  --purpose=encryption --protection-level=hsm
```

Sharing the key doesn't share its permissions: the grants that give the EFS key service access have to be run for every region the key serves. The key itself is optional, and disabling it stops end customers' requests.